A bicycle-repair chain has written shop guidance on wheel truing, brake bleeding, e-bike batteries and many other jobs. Its developer pastes all of it into the workshop assistant's main instructions, although a mechanic's question usually touches one job.

Claude Managed Agents has a dedicated field for this material. The optional `skills` array, passed to `agents.create()`, supplies customized "best-practices" context with progressive disclosure, meaning the content is revealed in stages instead of all at once. An agent can hold up to 500 skills.

That separates two kinds of text. The `system` field is the system prompt that defines the agent's behavior, limited to 100K characters, and suits the assistant's role and tone. The job-by-job shop guidance fits `skills`. Skills are set on the agent object, and a session created with the `agent_with_overrides` form can override them for that session only.